**I assume I have to pay Deepgram up front just to get an API key for the Claude Cookbooks example. Is that so?**

Not according to the Deepgram README in the Claude Cookbooks (`anthropics/claude-cookbooks` on GitHub). It says developers who are ready to begin can get a free API key and free credits from the Deepgram Console, which is at console.deepgram.com; the sign-up link is https://console.deepgram.com/signup. With that key and those credits, the README says, you can start building with Deepgram's speech, text and intelligence APIs, whose reference is linked at https://developers.deepgram.com/reference/. The key in question is a Deepgram API key, obtained from Deepgram's own console.